**Fetching a user profile with AWS credentials**

With an AWS access key ID, secret access key, session token, region and workspace ID in environment variables, curl can retrieve a Claude user profile using a SigV4 signature. The key pair goes to `--user`, the session token to `x-amz-security-token`, and the workspace ID to `anthropic-workspace-id`.

```bash
curl https://aws-external-anthropic.$AWS_REGION.api.aws/v1/user_profiles/$USER_PROFILE_ID \
    -H 'anthropic-version: 2026-10-21' \
    --aws-sigv4 "aws:amz:$AWS_REGION:aws-external-anthropic" \
    --user "$AWS_ACCESS_KEY_ID:$AWS_SECRET_ACCESS_KEY" \
    -H "x-amz-security-token: $AWS_SESSION_TOKEN" \
    -H "anthropic-workspace-id: $ANTHROPIC_AWS_WORKSPACE_ID"
```

This is the Claude Platform on AWS form of the beta Get User Profile endpoint.